**The layers and flow of a macOS Zoom Meeting SDK app**

The Zoom plugin is a partner-built Claude plugin in the GitHub repository anthropics/knowledge-work-plugins, made for planning, building and debugging Zoom integrations. Its Meeting SDK skill includes a macOS architecture reference, which describes a desktop meeting app as four layers.

The first layer is the app shell, the AppKit/Swift UI integration layer. The second is the meeting coordinator, a state machine for joining and starting meetings. Third comes the SDK service/controller layer, which consists of the `ZoomSDK` class together with the service delegates. The fourth is a backend signing/token service.

The same reference gives a flow that orders these parts differently from the layer list. It reads `macOS App -> Meeting Coordinator -> Backend Signature Service -> Meeting SDK`. In the list of layers the backend comes last, while in the flow the backend signature service stands between the coordinator and the Meeting SDK.

Each stage of the flow has one concern attached to it. User actions feed into the macOS app. The meeting coordinator holds state and the retry policy. Role/token policy belongs to the backend signature service. At the end of the chain, the Meeting SDK reports through service delegates.

Reading the layer model and the flow together pairs the coordinator's join/start state machine with its retry policy, pairs the signing/token service with the role/token policy, and places the service delegates on the SDK side in both descriptions.